To annotate a Python function that sends one turn of a message thread (the Claude Messages API beta that holds a conversation server-side for a short time), you need a type for outgoing messages and another for Claude's reply:

```python
from anthropic.types.beta import BetaMessage, BetaMessageParam

def send(new_messages: list[BetaMessageParam]) -> BetaMessage:
    ...
```

What `client.beta.messages.create` hands back is a `BetaMessage`. The new messages, like each item in the conversation history your code keeps, are `BetaMessageParam` values. Anthropic's Python SDK exports both from `anthropic.types.beta`.